**Q: Our connector ships inside a plugin alongside a few others. Users installing it say Claude never offered to create an account with us. Broken?**

That's expected. When a person adds a plugin (a bundle of connectors and tools) containing your connector together with others, Claude doesn't display the **Continue with Claude** dialog box at that moment. It can still show up later, during the plugin's setup, so have users watch for it there.

Two similar cases are worth ruling out in support tickets. The dialog box doesn't appear in Claude for iOS or Claude for Android, and it doesn't appear when someone added your server as a custom connector. Sign-up from your connector is part of signing in with Claude, which is in beta.